**An API change we want the agent to make touches both our backend and frontend repositories. Can I set one GitHub token at the top of the Ruby session call and list the URLs underneath?**

Write it per repository instead. In Claude Managed Agents (beta), the session's `resources` array gets one `github_repository` hash for each repository. The example below gives every hash its own `mount_path` and its own `authorization_token` field.

```ruby
resources = [
  {
    type: "github_repository",
    url: "https://github.com/org/frontend",
    mount_path: "/workspace/frontend",
    authorization_token: "ghp_your_github_token"
  },
  {
    type: "github_repository",
    url: "https://github.com/org/backend",
    mount_path: "/workspace/backend",
    authorization_token: "ghp_your_github_token"
  }
]
```

Pass this array as `resources:` to `client.beta.sessions.create`. The frontend is then mounted at `/workspace/frontend` and the backend at `/workspace/backend`, both on the same session.